Skills are reusable, encoded workflows that teach Claude how to complete specific tasks in a repeatable way. They consist of instructions, templates and, optionally, scripts, and they are best used for work that follows a standard format. Anthropic calls them especially valuable in heavily regulated industries like financial services and insurance, where consistency matters. A credit memo skill, for example, captures the firm's template, required disclosures and formatting. A KYC skill captures the onboarding checks the compliance team runs on every new client.